`user.message` events carry special weight under the `auto` permission policy of Claude Managed Agents (beta), the policy in which the server evaluates each tool call. Any text in them is read as your instruction, and so is the description in a `user.define_outcome` event. End-user text that your application relays into the session gets the same treatment. If you relay such text, give `bash` the `always_ask` policy, which holds calls for approval, and do the same for any custom tool that end-user text alone should not make run.

```python
{
    "name": "bash",
    "enabled": True,
    "permission_policy": {"type": "always_ask"},
}
```